**Reference: the output template of `generate-account-plan`**

Given a company name or domain, the `generate-account-plan` command generates a comprehensive strategic account plan. The command belongs to the partner-built Common Room plugin in Anthropic's anthropics/knowledge-work-plugins GitHub repository. Its template has eight sections, in this order:

1. Executive Summary
2. Account Overview
3. Stakeholder Map
4. Engagement Analysis
5. Recent News, which appears only if a web search was run and gives findings with sources and dates
6. Opportunities
7. Risks
8. Prioritized Action Items

The Executive Summary runs 3-4 sentences and covers the relationship status, the key opportunity, the primary risk and the recommended priority. A table of seven fields follows it, where ARR stands for annual recurring revenue and Opp Stage for opportunity stage:

```
### Account Overview
| Field | Value |
|---|---|
| Industry | ... |
| Size | ... |
| Domain | ... |
| CRM Owner | ... |
| Opp Stage | ... |
| ARR | ... |
| Scores | ... |
```

Numbered lists make up the last three sections, and each has a fixed item shape:

```
### Opportunities
1. [Signal-backed opportunity with specific next step]
2. ...

### Risks
1. [Signal-backed risk with mitigation]
2. ...

### Prioritized Action Items
1. [Specific action] — [Owner suggestion] — [Timeline]
2. ...
3. ...
```

Every opportunity is backed by a signal and paired with a specific next step, and every risk is backed by a signal and paired with a mitigation. An action item has three parts: the specific action, a suggested owner and a timeline.